The return on a content investment is found by dividing attributed revenue by content production cost, which gives content ROI. How well content fits its audience, and how good the user experience is, shows in single-page sessions as a share of total sessions, the bounce rate. Both formulas belong to the content marketing table of the performance-report skill, in the marketing plugin of Anthropic's knowledge-work-plugins repository, next to scroll depth, average time on page, pageviews, unique visitors, social shares, backlinks earned and leads attributed to content.